**Q: I'm still learning this. Why would a skill for updating a financial model, like model-update in anthropics/financial-services, care about how many shares a company has?**

The reason is EPS, or earnings per share, which depends on the number of shares that earnings are divided among. The model-update skill warns about this in its important notes: "Share count matters — dilution from stock comp, converts, or buybacks can materially affect EPS". Stock comp is stock compensation, and converts are convertible securities.

The workflow acts on that warning in Step 2, "Plug New Data", where share count (buybacks, dilution) is one of the balance sheet and cash flow items that Claude is told to update.